The pattern of offering both an Anthropic Directory listing and a custom connector gives Claude users two ways to reach the same vendor's MCP server. One path is the directory listing, with safe, broadly applicable defaults. The other is a separate URL that enterprise customers add to Claude as a custom connector, with elevated permissions or tenant-specific configuration. A developer who uses this pattern should document both paths in their own product docs. Either path has a shareable link: the directory listing URL or the custom connector install link.